**Q: We're retiring a plugin that we deployed with the org-plugins directory. If I delete the folder, does it disappear from everyone's Claude Desktop? Our fleet is a mix of old and new app versions.**

Removing the plugin's folder from `org-plugins/` is the right way to withdraw it in Claude Desktop on 3P, but the result depends on the app version on each device.

Claude Desktop 1.46388.1 or later unregisters each user's copy at the next sync, which happens at launch or when a session starts. Versions earlier than 1.46388.1 leave the copy installed, so on your older devices users will still have the plugin after the folder is gone. Because `org-plugins/` is a system-wide directory on each device, remove the folder from every device it was copied to.